"What string identifies this agent?" asks a developer at a solar panel installer, who needs it to match an agent to an account on the login server. His guess was the agent ID alone.

In self-hosted Claude Managed Agents, the deployment signs workload authorization grants, and the string he needs is the grant's `sub`. He can build it from three parts: the deployment's issuer URL with `wimse` in place of `https`, then `/issuers/default/agent/`, then the agent ID. For an issuer URL of `https://agents.example.com`, with `AGENT_ID` and `TENANT_ID` as placeholders:

```
wimse://agents.example.com/issuers/default/agent/AGENT_ID
```

There is one exception. If the deployment's operator gives him a tenant ID for the agent, it replaces `default`:

```
wimse://agents.example.com/issuers/TENANT_ID/agent/AGENT_ID
```

In Keycloak, this value goes into **User ID** when he links the agent's user to the deployment's identity provider.